The Contact Center Android 5-Minute Preflight Runbook is a file in the Zoom plugin, a Claude plugin for planning, building and debugging Zoom integrations. It is kept in Anthropic's knowledge-work-plugins GitHub repository under `partner-built/zoom-plugin`, at `skills/contact-center/android/RUNBOOK.md`. The runbook is meant to be used before deep debugging of a Zoom Contact Center integration on Android. It describes itself as a recommended operational convention rather than a required skill file, and it names `SKILL.md` as the entrypoint of the skill.